Halfway through the afternoon, Aiko realizes that the refactor she began in a local session of the Claude Desktop Code tab won't finish before she has to pack up her laptop. Retyping all the background into a fresh conversation sounds tedious.

**Continue in cloud** handles the handoff. She opens the **⋯** menu, found after the session title or on the session's row in the sidebar, and selects it. A cloud session starts, and her conversation comes along as a summary.

She reads the dialog before confirming, because it answers two questions: whether her files move too, and whether the original session gets archived once the cloud one is ready.

This route is closed to sessions that run over SSH or in WSL. Aiko's session is local, so it qualifies.